# Troubleshooting: prompt cache misses in a Claude Code mod

**Applies to:** JavaScript mods that call `$.model.complete` with a cache breakpoint, which is a `{ text, cache: true }` block marking the end of the prefix (the start of the request) to cache. Arrays of blocks require Claude Code v2.1.292 or later.

## Read the two counters

The result of the call carries a `usage` object. `usage.cache_creation_input_tokens` is the number of tokens that the call wrote to the cache, and `usage.cache_read_input_tokens` is the number that it read. A healthy pattern is a write on the first call, followed by reads on later calls that arrive within the TTL, the time a cache entry lasts after its last use.

## Symptom: every call writes and none reads

There are two explanations. Either the prefix isn't the same from one call to the next, or the gap between calls is longer than the TTL. An entry lasts five minutes after its last use, and the TTL comes from the user's Claude Code settings, not from the call. Setting `subagentPromptCacheTtl` to `1h` gives one hour.

## Symptom: both counters stay at zero

When the model answered and both fields are zero, nothing was cached. Work through four causes:

| Cause | What happens |
| :- | :- |
| The prefix is under the model's minimum length | The API doesn't cache it and returns no error |
| A `DISABLE_PROMPT_CACHING` variable applies to the model | Claude Code removes the breakpoints and sends the text uncached |
| A gateway strips `cache_control` | The field that carries the breakpoint is removed, and the gateway can still return success |
| Another mod rewrites the start of the text | Claude Code sends the text without breakpoints |

Check `r.isAnswered` on the result `r` first, since this diagnosis applies to calls that the model answered.